**Question answering and text analysis in Claude**

Question answering and text analysis are the Claude capabilities that enable interactive systems and personalized experiences, according to a reference answer in the evaluation set of the Claude Cookbook's Retrieval Augmented Generation guide. Text analysis here includes understanding sentiment and preferences, which the answer emphasized as part of personalization. The guide was published July 2, 2024, and its recorded run used Claude 3 Haiku and Claude 3.5 Sonnet.